**A pairing conversation about a deployment agent (async tools, Claude Messages API)**

Two engineers discussed an agent whose `build_image` tool takes several minutes. It uses async tools on the Claude Messages API: the call is first answered with `status: "running"`, and the outcome follows as a late result, a second `tool_result` with the same `tool_use_id`.

**Ines:** Claude said the build was underway, the response had `stop_reason: "end_turn"`, and my program exited.

**Tomas:** Then the build's result was never sent. The loop may stop only when no call is running. After `end_turn` there's no `wait` call to answer, so you wait in your code until a call has a result and send it in a `user` message. Claude can then call tools or end its turn again.

**Ines:** My `deploy` tool needs the user's approval. I treat the next `user` message as the go-ahead.

**Tomas:** The message with late results comes from your application, so it must never count as approval of a risky call.

**Ines:** What if Claude calls `build_image` a second time?

**Tomas:** It's rare, but Claude can repeat a call and leave the late result unused. Our builds cost money, so make a repeat safe. Return the job that's already running, or its stored result, and don't start another build.

**Ines:** I also append every response to `messages`.

**Tomas:** Check `content` first. A turn-ending response can have no blocks, and you should leave that one out.

**Ines:** Would the API reject it?

**Tomas:** No, it accepts an empty response followed by the late result. The risk is that Claude might call `wait` and not report the result.